One million input tokens plus one million output tokens add up to a different base cost depending on the Claude Opus version. The total is $90 ($15 input, $75 output) on Claude Opus 4 and Opus 4.1, which are retired apart from certain cloud platforms. It is $30 ($5 input, $25 output) on Opus 4.5, 4.6, 4.7, 4.8 and 5. The smallest total, $24 ($4 input, $20 output), goes with Claude Opus 5.5 and Claude Opus 5.6.